Designers, writers and engineers at an animation studio all work in Claude Enterprise every day. The studio's tools developer has been handed a task that sounds invisible to them: switch Claude over to an encryption key kept in the studio's AWS account. He intends to do it quietly over lunch.

The change may be visible to his colleagues. The feature is customer-managed encryption keys (CMEK) with AWS KMS, and on Claude Enterprise some features turn off or change when CMEK is in use. Knowing which ones are affected is a listed prerequisite, to be settled before setup begins. He should review the features that turn off or change under CMEK, compare them with what the studio relies on, and only then continue. The setup also calls for an Owner or Primary Owner on Claude Enterprise.